**"XML parsing error: mismatched tag" in an LLM-judged evaluation**

This error shows that parsing an LLM judge's XML verdict can fail. The recorded summary-indexing run of the July 2024 Claude Cookbook guide "Retrieval augmented generation", with Claude 3.5 Sonnet as judge, logged it once among its first 16 questions:

```
ERROR:root:XML parsing error: mismatched tag: line 9, column 2
```

On that question, the 13th of 100, the judge's explanation quoted literal `<thinking>` and `<answer>` tags inside its own XML. The evaluation did not stop and went on to the next question.